# Collections in class-derived schemas: arrays, lists and maps in Claude structured outputs

Collection types are where a class and its derived JSON schema can differ from what a developer expects. This comparison covers structured outputs (replies that follow a JSON schema) in the Claude PHP and Java SDKs.

**A PHP array of scalars.** Any `array` property is typed `"array"`. If the elements are strings or integers (`string[]`, `int[]`), the PHP SDK stops there and emits `{"type":"array"}`. No `items` schema, the part that defines what each element looks like, is included.

**A PHP array of models.** Element structure is included only when each element is a nested `StructuredOutputModel`. Either declaration below works:

```php
#[Constrained(itemClass: Track::class)]
public array $tracks;

/** @var Track[] */
public array $bonusTracks;
```

**A Java list with a constraint.** The Java SDK understands Swagger Core (OpenAPI 3) annotations for constraints that belong to a particular type. `@ArraySchema` applies to lists and `@Schema` covers cases such as a date format on a string:

```java
import io.swagger.v3.oas.annotations.media.ArraySchema;
import io.swagger.v3.oas.annotations.media.Schema;

static class Album {
    @ArraySchema(minItems = 1)
    public List<String> performers;

    @Schema(format = "date")
    public String releaseDate;
}
```

Should a Jackson annotation and a Swagger annotation both set one schema field, the SDK keeps the Jackson value.

**A Java map.** A field declared as a `Map` leaves `"properties"` empty in the derived schema. The Java SDK requires at least one property from each class, so this is reported as a validation error. A field such as `List<Credit>`, where `Credit` is a class with `public` fields, is a shape from which the SDK can derive a schema.